A nonprofit's part-time IT volunteer removed the confirmation for calendar deletions, trusting that an automatic safety check would review them. Staff say they see no mode offering such a check when they start a task.

In Claude Desktop, tasks offer Auto mode only if `autoModeEnabled` is `true`, and Auto mode is where the safety classifier checks Claude's calls. If the key isn't `true`, an `allow` in the local Microsoft 365 connector's `toolPolicy` for a send tool, `outlook_delete_event`, `outlook_respond_to_event`, or `outlook_set_vacation` removes the prompt and nothing checks the calls. The volunteer should set `autoModeEnabled` to `true` or change the tool to `ask`.

Gaps remain with Auto mode on. The `allow` lets a mod's own calls to the tool run with no prompt and no check, in Auto mode too, and Manual tasks, Accept edits tasks, and Chat stay unchecked.